Between three and five PNG images, none narrower than 1000px, accompany an MCP app submitted to the Claude connector directory. What they show is restricted too: the crop covers just the app's response, so prompt text stays out of the frame. This screenshot requirement is the last of the hard review criteria tabled in `directory-checklist.md`, shipped with the `build-mcp-app` skill of the `mcp-server-dev` plugin.